**If a checkpoint is validly signed, does its first line matter? It looks like a label.**

It is checked before the signatures. The first line of a checkpoint in the Access Transparency transparency log (beta) is the origin, and it has to equal, byte for byte, the string you derived yourself: `axt.anthropic.com/<your organization UUID>`. If it differs, reject the checkpoint before doing anything else with it.

This is not limited to the checkpoint you start a run with. An inclusion proof response from the Compliance API can carry a different checkpoint. Check that one's origin line and signatures too, then link it into your history with a consistency proof. Only after that may you verify an event against it.